Darnell maintains an hourly sync that copies newly changed Claude pages into his company's internal search catalog. Each run starts exactly where the previous one ended, 09:00 to 10:00 and then 10:00 to 11:00. Now and then an item never arrives, and no error is logged.

The sync uses the `updated_at` filters of `GET /v1/compliance/apps/code/artifacts` in the Claude Compliance API. Those filters match an eventually-consistent index, so an Artifact's index update can lag its publish. Adjacent windows with no overlap silently miss such items.

For incremental export, Darnell should apply a generous overlap margin between windows by setting `updated_at.gte`, an RFC 3339 timestamp, well before the end of the previous window. Some Artifacts will then come back in two runs, so he dedupes them by `id`. Artifacts whose `updated_at` is null never match a time filter, so only an unfiltered listing finds them.